The on-call engineer at a travel startup, Kwame, is tired of alerts that say only "unrecognized error from Claude API". His TypeScript error handler matches on a list of known codes written in early December 2026, and anything newer falls into the generic bucket.

Two releases of the Anthropic TypeScript SDK added codes that belong on his list. Version 1.21.0, released on 2026-12-14, added `mcp_server_name_invalid`. Version 1.23.0, released on 2026-12-18, added three more: `organization_mcp_servers_disabled`, `organization_media_urls_disabled` and `schema_compilation_rate_limit_exceeded`. Two of these four codes name servers for MCP, the open standard. An upgrade to version 1.23.0 or later covers all four, while stopping at 1.21.0 or 1.22.0 brings only `mcp_server_name_invalid`. Kwame upgrades, gives each code its own branch in the handler, and has the alert print the exact code.